**Clients with their own TLS stack in the srt Windows sandbox**

Anthropic Sandbox Runtime (srt) keeps HTTPS working in its alpha Windows sandbox for clients that ship their own TLS stack instead of using the operating system's Schannel. These include Node, Python, Java and Go programs, the msys2 or Git for Windows `curl` built with OpenSSL, and Git for Windows itself. For git, the sandbox selects the OpenSSL backend through a setting in the git config it injects:

```
http.sslBackend=openssl
```

All of these clients get their trust roots from environment variables.